A quality engineer reviewing a bidder list wants to know why these particular finishing shops were chosen for his part. If the part was filed under the wrong kind of process, the wrong suppliers would be asked.

The `supplier-quote-request` skill in Claude for Manufacturing starts from the `### Approved suppliers` table in `## Plant context`, where each row is a commodity with its approved suppliers and notes. The skill tells Claude to find the commodity that the part or process belongs to and to say which row it matched and why. Its own example reads: "black oxide, matched on the drawing note 'black oxide per MIL-DTL-13924'". With that line, the engineer can check the match against the drawing himself.

When two rows could match, the instruction is to ask the buyer which one applies and not to pick one.